"Will the photo feature survive if we switch models?" asks the lead engineer of an insurance claims app, which sends pictures of dented cars to Claude and has a model ID in a config file. The answer depends on whether the new ID supports Claude vision, the stable capability for sending images to Claude. These models support it:

- Fable: `claude-fable-5-2`, `claude-fable-5-1`, `claude-fable-5`
- Mythos: `claude-mythos-5-2`, `claude-mythos-5-1`, `claude-mythos-5`, `claude-mythos-preview`
- Opus: `claude-opus-5-6`, `claude-opus-5-5`, `claude-opus-5`, `claude-opus-4-8`, `claude-opus-4-7`, `claude-opus-4-6`, `claude-opus-4-5-20251101`
- Sonnet: `claude-sonnet-5-6`, `claude-sonnet-5-5`, `claude-sonnet-5`, `claude-sonnet-4-6`
- Haiku: `claude-haiku-5-5`, `claude-haiku-4-5-20251001`

A move from `claude-sonnet-4-6` to `claude-sonnet-5-6`, for example, stays within that set, and so does a move to `claude-haiku-5-5`. Two of the IDs carry a date suffix, `claude-haiku-4-5-20251001` and `claude-opus-4-5-20251101`, which the engineer should copy exactly.